Claude Opus 4.1 is retired, except on Claude Models on Google Cloud (Google managed) and Bedrock. Claude Opus 4 and Claude Sonnet 4 are retired too, with Claude Models on Google Cloud (Google managed) as their exception. Claude Sonnet 4.5 is retired except on Amazon Bedrock (bedrock-runtime). A retired Claude model may still be available on other cloud platforms.